# Questions and answers: word-for-word memory migration to Claude Enterprise

Memory migration is one part of moving Claude Desktop from a cloud provider, a setup called Claude (third-party), to Claude Enterprise.

**Who switches it on?**
Anthropic does, one organization at a time. The organization's Anthropic account team can say whether it is on.

**On which computers does it run, and who approves it?**
It runs only where the configuration key `importThirdPartyHistoryIntoOrgUUID` is deployed. Deploying the key is the sole approval on the organization's side, and Claude does not ask users first.

**Is a computer that already migrated left out if Anthropic enables the feature later?**
No. Claude still copies the memory on that computer, provided the key remains deployed there.

**What gets copied?**
Claude copies the memory notes that it kept for the user in Claude (third-party) and the project memory of migrated projects. The wording is unchanged, and users get no chance to pick or review notes beforehand.

**Where do the copies end up?**
They land in Claude Enterprise on the same computer, serving as the user's memory there and as the memory of each migrated project. Since Claude Enterprise tasks can read them, the content can reach Anthropic along with those tasks.

**What is skipped?**
The exclusions include the following, among other things:

- the user's **Instructions for Claude**
- a note whose name matches one already in Claude Enterprise on that computer
- memory that Claude can't confirm belongs to the organization
- the memory of a project whose memory Claude Desktop has already started to move to the user's Claude account